JQL operators connect a clause (a field such as `status`) to the condition it must meet in a Jira issue search. The jira-api skill, part of the jira plugin in `anthropics/claude-tag-plugins`, lists the set shown below in its JQL reference. It glosses `~` as "contains" and pairs `IS EMPTY` with `IS NOT EMPTY`.

```
=   !=   >   >=   <   <=
IN   NOT IN
~ (contains)   !~
IS EMPTY / IS NOT EMPTY
WAS   WAS IN   WAS NOT IN   CHANGED
```